To keep deliveries small and avoid sending outdated data on retries, Claude Managed Agents leaves the full object out of its webhook payloads. What a handler receives from this beta feature is the event's `type` and `id`. A handler that gets `session.updated` and wants the session's new name or configuration therefore has to make its own `GET` request for the session.